**The Project instructions setting in Claude Code**

**Project instructions** is a setting in Claude Code's `/config` that controls which instruction files Claude reads. It can be changed so that Claude reads both `AGENTS.md` (project instructions written for AI coding agents) and `CLAUDE.md` (persistent instructions written for Claude), or so that Claude reads only `CLAUDE.md`.

```
/config
```

Reading `AGENTS.md` directly needs Claude Code v2.1.277 or later, and some sessions can't read it, in which case it is imported from a `CLAUDE.md`.